Two engineers on a tabletop game-master app each ran a replay after a fix, and both saw no lost reasoning. One used long puzzle-solving sessions in which most turns sent reasoning back. The other used brief dice-roll exchanges that rarely did. They ask whether both results count.

The app runs on Claude Mythos 5.2, a model with preserved thinking. The Claude API checks each replayed `thinking` block against the conversation that produced it, and in `drop_block` mode it drops blocks that fail.

Only the first result is valid. Zero dropped blocks is the desired outcome on a test slice that replays thinking on most turns; on any other slice, zero is a broken measurement. The second engineer can see how many blocks a capture will replay by running `drop_block_probe.py` with `--dry-run`.